Smoke tests pass, responses come back, and nothing errors, so the team behind a construction-estimate assistant declares its new protected setup live. A week later someone notices that one backend service still holds a credential from before the change.

A successful response does not prove that Enterprise Frontier Safeguards (EFS) applied. On Claude Platform, a Messages API request goes through the workspace that its credential acts on, and a request that goes through the wrong workspace can succeed without EFS. The old credential may have been sending traffic through a workspace other than the EFS one.

The fix is to check each service's credential and set the workspace in the way that credential requires: an activated CLI profile for CLI sign-in, `workspace_id` in the token exchange when a federation rule covers several workspaces, the `anthropic-workspace-id` header for a multi-workspace credential, or the scope of a single-workspace Developer API key.